A single Haiku model, `claude-haiku-5-5`, can determine for itself whether and how much to think on each request. The other Claude families have more entries. Mythos has `claude-mythos-5-2`, `claude-mythos-5-1`, `claude-mythos-5` and `claude-mythos-preview`; Fable has `claude-fable-5-2`, `claude-fable-5-1` and `claude-fable-5`; Sonnet has `claude-sonnet-5-6`, `claude-sonnet-5-5`, `claude-sonnet-5` and `claude-sonnet-4-6`; Opus has `claude-opus-5-6`, `claude-opus-5-5`, `claude-opus-5`, `claude-opus-4-8`, `claude-opus-4-7` and `claude-opus-4-6`. Together they are the models that support adaptive thinking on Claude Platform.